Comparing two company briefs, a business development lead sees that the suggested talking points sit further in from the margin than the plain lists about the company's relationships. He wants to know whether that is inconsistent formatting.

The difference is intended. The tear-sheet skill in the S&P Global plugin, from Anthropic's anthropics/financial-services GitHub repository, defines two bullet styles. Synthesis/analysis bullets, used in Earnings Highlights, Strategic Fit, Integration Considerations and Conversation Starters, get a left indent of 360 DXA (a layout unit; 360 equals 0.25") with a hanging indent. They are interpretive content, so they should look distinct from data tables and prose. Informational bullets in relationship sections use a 180 DXA indent with no hanging indent.

The marker never changes. Every tear sheet type uses the single character •, without mixing in -, ▸ or numbered lists.